**Manage -> Webhooks** is the Console page where endpoints for Claude Managed Agents webhooks are registered. It is the only place to do so, because a programmatic API for managing endpoints does not exist yet. The page also supports rotating the signing secret, the key used to verify that a delivery came from Anthropic.